**Oops. A typo crept into the domain I gave when setting up our MCP tunnel for Claude Enterprise, and setup saved it. Is that value permanent?**

It isn't. When setup has stored the wrong domain or the wrong ID, you can correct the stored value.

An MCP tunnel lets claude.ai use a private Model Context Protocol (MCP) server as a custom connector, and each tunnel has its own tunnel domain, such as `abc123.tunnel.anthropic.com`. Route names become subdomains of it, so a route called `docs` with the server path `/mcp` gives the connector URL `https://docs.abc123.tunnel.anthropic.com/mcp`. After making the correction, test the tunnel from Claude. A browser or `curl` won't work as a check, since only Claude can send requests to the tunnel domain.